**Writing a resolver for a member's effective plugin setting**

*I want to compute, per person, the installation setting of an organization-owned Claude Enterprise plugin. What's the logic, and which "groups" count?*

The groups are the role-based access control groups managed in User management. For each member, collect only the groups that hold a setting for this plugin.

If that set is empty, the member gets the organization-wide value, which the Plugins API reports in `organization_installation_preference`. Otherwise, take the most permissive group setting, ranked `required`, `auto_install`, `available`, `not_available`. Someone in Sales (`available`) and Support (`auto_install`) therefore gets `auto_install`, whatever the organization-wide value is.

Recompute after group changes: deleting a group removes its settings from every plugin, which can move its former members to another group's setting or the organization-wide value.